**Q: Our HPC cluster doesn't let anything keep running on the login node. Is there still a way to hook it up to Claude Science?**

Yes, connect from inside a job. When a cluster doesn't let programs keep running on the login node, start a job with this command:

```
srun --pty bash -l
```

Then run the **Add compute** command there to connect the cluster to Claude Science (beta) as your own compute.

Two conditions apply. The compute node needs internet access, and the connection lasts only as long as the job: when the job ends, the connection to Claude Science ends with it.